**Which API remembers the conversation, and how mature is it?**

To have Claude Platform rebuild a conversation from a previous response `id` before it calls the model, a developer works with the Messages API, since that is where support lives. The feature is called message threads. Its status does not vary with the model choice: `claude-fable-5-2`, `claude-sonnet-4-6`, and `claude-opus-4-8` all have it in beta, as does each other model. Requests therefore need the beta header `message-threads-2026-08-12` whichever model they target.